**`BetaRequestDocumentBlockParam` and `DEFAULT_MAX_FILE_BYTES`**

`BetaRequestDocumentBlockParam` is the name that the `anthropic` Python SDK 1.x uses in place of `BetaBase64PDFBlockParam`, and `DEFAULT_MAX_FILE_BYTES` takes over from `READ_MAX_BYTES`. Three HTTP-related names change as well: `Transport`, `AsyncTransport` and `ProxiesTypes` give way to their names in `httpx2`, the HTTP library that 1.x depends on. References to the old identifiers break after the upgrade.

| 0.x | 1.x |
|---|---|
| `BetaBase64PDFBlockParam` | `BetaRequestDocumentBlockParam` |
| `READ_MAX_BYTES` | `DEFAULT_MAX_FILE_BYTES` |
| `Transport`, `AsyncTransport`, `ProxiesTypes` | `httpx2` names |